**How should I isolate a low-trust agent from a high-trust one on Google Cloud?**

*So here's our situation. We run Claude Managed Agents on Claude Models on Google Cloud (Anthropic managed). One agent is an experiment that browses the web, and another changes records in production using stored credentials. I'd like them properly separated. Are two workspaces enough?*

Use two Google Cloud projects. Google Cloud IAM controls access on this platform, and a role covers every workspace inside its project, so two workspaces in one project are both reachable through the same role.

Put the experimental agent's workload and its vaults, which hold an agent's credentials, in one project. The production workload and its vaults go in the other. Managed Agents is in beta on Claude Models on Google Cloud (Anthropic managed).